Yuki administers Claude Desktop on 3P and has placed company plugins, which include MCP servers for internal tools, in each device's `org-plugins` directory. Before deploying a policy that blocks ad hoc plugin loading, she needs to know whether staff will lose those servers.

They won't. The managed Claude Code setting `disableSideloadFlags`, when deployed through MDM, OS-level policy or a managed settings file, stops the desktop app from passing the plugins it manages to Code and Cowork sessions on the user's machine. In Claude Desktop on 3P, MCP servers from plugins deployed to `org-plugins` stay available in both kinds of local session, because the desktop app connects to them itself.

Yuki should confirm app versions first: these Code sessions failed at startup before Claude Desktop v1.37937.0, and these Cowork sessions before v1.44121.0.